Working in the terminal with Claude Code and chatting in Claude both draw on the same limits for a paid plan subscriber, because usage across the two interfaces is combined. A heavy Claude Code session therefore counts toward those limits just as conversations do. When a Pro, Max, or Ultra subscriber fully uses an included limit, usage credits, if enabled, cover continued use in either interface at pay-as-you-go pricing.